Priya is building an internal tool for a small law office and has the text of a long agreement in a Python variable. She needs a working first request that returns a careful legal summary.

The Claude Cookbook guide "Summarization with Claude" (August 2024) uses one Messages API call pattern in Python across its basic, multi-shot and guided summaries. Here `client` is the API client and `prompt` holds the instructions plus the document:

```python
max_tokens = 8192
response = client.messages.create(
    model="claude-sonnet-5-5",
    max_tokens=max_tokens,
    system="You are a legal analyst known for highly accurate and detailed summaries of legal documents.",
    messages=[{"role": "user", "content": prompt}],
    stop_sequences=["</summary>"],
)
```

The `system` text casts the model as a legal analyst, and the document travels in a single user message. In the guide's functions, `max_tokens` is a parameter that defaults to 8192. The stop sequence pairs with a prompt line asking for the summary inside `<summary></summary>` tags, so Priya includes that line in her prompt.